To describe how a plant is arranged, a user setting up Claude for Manufacturing can hand over a shift calendar or pattern, a part master / routing export, an approved supplier list, and whatever machine classes, setup times or cutting data the plant keeps. For the commercial side, the files sought are a recent customer quote, a standard supplier RFQ (request for quote) package, standard supplier quality clauses and commercial terms, and a trade study or design memo. The plugin's `onboarding` skill lists these under "Plant setup" and "Quoting and commercial" in its Step 2 intake prompt.